The minimum cacheable prompt length, the shortest prompt that Claude prompt caching stores, is above 512 tokens on several models. Claude Opus 4.8, Opus 4.1, Sonnet 5 and Sonnet 4.6 need 1,024 tokens. Claude Mythos Preview and Opus 4.7 need 2,048 tokens. Claude Opus 4.6, Opus 4.5 and Haiku 4.5 need 4,096 tokens. These values hold where each model is available on the Claude API, Claude Platform on AWS, Claude Models on Google Cloud (Google managed) and Claude in Microsoft Foundry.